An engineering director has three requests on her list. All developers need Claude's coding tool, the on-call team wants quicker responses while fixing incidents, and the application security group wants help hunting for vulnerabilities. She would rather not give everything to everyone.

Custom roles on Claude Enterprise plans list these as three capabilities. Claude Code gives access to Claude Code. Fast mode gives access to faster model options for Claude Code. Claude Security lets members find and fix security vulnerabilities in their code with Claude. She can have a developer role, an on-call role and a security role assigned to the matching groups, with members set to "Custom" and each feature enabled at the organization level.

The security role needs one extra check: when the Claude Code cloud sessions capability is off, members can't start fixes in Claude Security.